Whenever a student finishes a lesson in her online pottery course, Mireille wants a follow-up to start on its own. She also wants to test it for one student and check afterward that it ran.

The Resend connector in the Claude marketplace covers this with two linked features, automations and events. It can create, list, get, update and remove automations, and it can review an automation's runs. It can send events that trigger automations for a contact, and it can create, update and remove event definitions. Mireille asks her AI agent to define an event for a finished lesson and to create the automation. She then has it send that event for a test contact and review the runs. Tools such as `create-automation`, `get-automation` and `get-automation-runs` belong to this part of the Resend connector.